Longer conversation histories, more complex context and richer agent training at an unchanged cost are the benefits claimed for people who write in dense languages such as Japanese. The reasoning is that their requirements consume fewer tokens than English versions, which gives non-English speakers an economic edge. Anthropic's case study on ChatAndBuild, a no-code development platform using Claude, makes this argument.